**Worked example: an Enterprise Owner reports an outage**

Priya is an Owner of an organization on a qualifying Claude Enterprise plan. One morning several colleagues tell her that Claude is failing for them during work that can't wait.

1. **She looks at platform status.** Anthropic's status page always shows it, so she checks there before writing anything.

2. **She picks the account to sign in with.** Priya also has a personal Claude account. Anthropic's support team sends replies to the email address on whichever Claude account was signed in when the conversation began. She logs in with her work account so that answers reach her work inbox.

3. **She opens the support messenger.** She clicks her initials in the lower left corner, selects "Help," then "Get help," clicks "Send us a message," and clicks "Accept." Owners and admins of organizations on qualifying Enterprise plans have prioritized options in the messenger, which is the faster path for a business-critical outage. Priya's role and plan meet both conditions, so she uses those options.

4. **She writes a complete first message.** Because she is reporting on behalf of colleagues, she includes their work email addresses, the error messages, screenshots, and when the issue started. This avoids an extra round of questions.

5. **She closes the window.** The Product Support team's answer appears in the messenger and arrives as an email at her work address.

6. **She adds her IT admin.** A conversation started in the messenger includes only her, so she replies from the email thread and cc's the admin, whose replies join the same conversation.